**Q: If I pass an instruction to `/hookify`, it ignores the chat history entirely, correct?**

No. With arguments, the hookify plugin's `/hookify` command tells Claude to treat them as your specific instructions, but also to analyze the recent conversation, meaning the last 10-15 user messages. The purpose is to pick up additional context and find examples of the behavior happening.

What changes without arguments is who does the searching. In that case the command has Claude launch the conversation-analyzer agent to find problematic behaviors. That agent scans user prompts for frustration signals and returns structured findings. The conversation is therefore consulted in both modes: as supporting context when you name a behavior, and as the origin of the behaviors when you don't.